Marta's Python agent writes an audit of broken website links to `/tmp/report.md`. Her tool returns that file's address, and she assumes the file will be opened and passed along to Claude. It won't be. In a Claude Agent SDK custom tool result, a resource block embeds content identified by a URI, and `resource.uri` is only that identifier. The SDK doesn't read from it, even when it looks like a local path such as `file:///tmp/report.md`. The handler has to place the content in the block itself:

```python
return {
    "content": [
        {
            "type": "resource",
            "resource": {
                "uri": "file:///tmp/report.md",  # Not a path the SDK reads
                "mimeType": "text/markdown",
                "text": "# Report\n...",  # The actual content, inline
            },
        }
    ]
}
```

So Marta puts the report's full Markdown in `text`. That field is the one to use in Python, because the Python SDK drops binary `blob` resources.